**The Claude Tag session sandbox**

Each session of Claude Tag, Claude working from Slack, runs inside an isolated sandbox that comes with a standard set of preinstalled tools. Sessions map to threads: two Slack threads are two sessions, and each has its own separate sandbox. When a repository needs a tool outside the standard set, its install commands go in the repository's `CLAUDE.md`.